Storage limits on the Files API are unaffected by the copies made when uploads are mounted in Claude Managed Agents (beta) sessions. Each mount yields an instance of the file that belongs to the session, and that instance has its own identifier, different from the original upload's. The identifier is a newly created `file_id`, which appears as `fileId` in Java, `fileID` in PHP, and `FileID` in C# and Go.